**Self-service or not? Who has to act before a control works**

Some controls on Claude Models on Google Cloud (Anthropic managed), the Anthropic-run Claude API reached through a Google Cloud project, are yours to change directly. Others depend on Anthropic first, which affects scheduling.

**You act alone.** The Compliance API setting is a toggle labeled **Compliance API** at `platform.claude.com/data-controls/compliance` in the Claude Console. Delay has a cost here: activity events from any period when it is off are never recorded and can't be recovered. The Activity Feed is available through the API.

**Anthropic acts, then you do.** Customer-managed encryption keys (CMEK) use Google Cloud KMS keys. Your Anthropic account representative turns CMEK on for the organization. After that you create, add, verify, and attach the key.

**You ask.** Zero data retention (ZDR) is provided on request.

**Access is selective.** Certain beta features are open only to selected organizations. The Anthropic organization that setup creates needs its own access, whatever your company's other organizations have.

**You act once conditions are met.** HIPAA readiness is enabled in the Claude Console by someone with `roles/claude.admin`, and it is permanent. It requires active negotiated pricing with Anthropic and an organization without ZDR. With a ZDR arrangement, you set up a separate organization in another Google Cloud project, and it needs active negotiated pricing too. The **HIPAA compliance** card may need a day or more to appear after pricing takes effect. If it still doesn't appear, or a requirement isn't met, contact your account representative or the Anthropic sales team.

When both CMEK and HIPAA readiness are in play, Anthropic might not email the record of Business Associate Agreement (BAA) acceptance if any workspace has such a key. Download the BAA from the card after accepting.